**Q: What's left for legal in the last phase of the integration-management workplan, around six months after closing?**

Day 180 is the final phase in the standard workplan of the integration-management skill, the post-closing M&A tracker in the corporate-legal plugin of Anthropic's claude-for-legal repository. Two of its legal-owned items depend on the entity rationalization decision from Day 90: an entity merger filing if the decision is to merge, or an entity dissolution filing if the decision is to wind down. Both are high priority, and so is full novation of the contracts that require the acquiror's name. The remaining item, at medium priority, is rep survival tracking, which means noting the upcoming expiry date.